Meeting preparer is one of ten pre-built agent reference architectures that Anthropic offers for financial services work with Claude. Its job is to assemble client and counterparty briefs ahead of calls. Anthropic places it in the research and client coverage group. A reference architecture in this sense is a template holding the skills, tools, and data connections a workflow needs, which a firm can tailor to its data sources and review steps.